About 5 to 6.5 seconds per question, with a running accuracy of 0.6000 at question 30 of 100: these numbers came from a run in which Claude 3 Haiku wrote answers and Claude 3.5 Sonnet graded them. The progress log printed the line `Processed 30/100 questions. Current Accuracy: 0.6000`. Absolute values will differ on current models. The run is one recorded end-to-end evaluation in the Claude Cookbook's guide to retrieval augmented generation (RAG), published July 2, 2024.